**The first assistant message travels twice and costs 5,000 once**

In Anthropic's three-request audit illustration, Claude's opening thinking and `bash` call take 5,000 tokens when generated. The client then includes that message in requests 2 and 3, and the user's prompt appears in all three. None of those repeats reduces the countdown again, so the whole turn spends 19,000 tokens out of 100,000. Charging resent messages only once within an agentic turn is a property of `task_budget`, the advisory allowance in beta on the Claude API under `task-budgets-2026-03-13`.